`/author-commerce-evals` is the command in Anthropic's commerce-builder plugin for Claude Code that builds the eval suite for a commerce agent, meaning a shopping agent or a merchant agent built on the anthropics/commerce-agents packages. The suite it produces has three parts: a runner, the first ten cases written against the user's own catalog, and a replay gate for CI.